**I added an MCP server to my Claude Code plugin. What are its tools called now, and can my commands use them?**

The tool-usage reference of the mcp-integration skill, part of the plugin-dev toolkit in anthropics/claude-plugins-official, says that once an MCP (Model Context Protocol) server is configured in a plugin, each of its tools becomes available under a name built from three parts:

```
mcp__plugin_<plugin-name>_<server-name>__<tool-name>
```

The parts are your plugin's name, the name of the server, and the tool's own name. Both commands and agents in the plugin can then use these tools just like the built-in Claude Code tools, referring to them by this full prefixed name.